Questions reach a sales operations analyst in two places: a Teams chat with the regional managers and his work inbox. He retypes each one before working on it, sometimes changing the wording, and afterwards has to hunt for the original thread to respond.

The Microsoft 365 connector for Claude Cowork removes both chores. It lets Cowork pull the stakeholder's data question from Teams or email and write the answer back as a reply. He sets it up under Customize → Connectors in Cowork, and he controls the permissions and access it gets.

Pulling the question from where it was asked also keeps the manager's exact words, which keeps the answer aimed at what was asked. The data itself comes through a different connector, such as Databricks, which lets Cowork read the semantic layer and run SQL against the lakehouse.